Rafael, a backend developer, answers confirmation questions in Claude Code from muscle memory: Down, then Enter. Since updating, that sequence leaves things untouched when he runs `/clear` while looking at a subagent's view.

The order of the choices changed in Claude Code 2.1.331, released November 23, 2026. These questions were changed to list Yes first:

- the question for stopping auto-connect in `/ide`
- the questions for `/clear`, `/compact` or `/rewind` in a subagent's view

The starting selection didn't move: the questions still start on No. As a result, Down followed by Enter answers No on them. Nothing is broken in Rafael's setup. When he really wants to clear, compact or rewind in the subagent's view, or stop auto-connect, he has to move the selection to Yes, the first entry, before pressing Enter.